The authentication startup notice in Claude Code appears when one or more configured Model Context Protocol (MCP) servers need authentication. It saves you from opening `/mcp` to discover which servers need sign-in. Only servers you can sign in to from Claude Code are counted. Before v2.1.218, the notice also counted claude.ai connectors that weren't connected in claude.ai, which you can connect only from claude.ai settings.